The on-call dashboard for a hotel concierge chatbot tracks HTTP failures and nothing else. After moving to Claude Fable 5.2, the engineer wants to know whether that will reveal a future bug that rewrites conversation history.

It depends on `prefix_mismatch_behavior`. Claude Fable 5.2 checks each returned `thinking` block against the `system` prompt, `tools` and messages before it, and this setting decides what happens on a mismatch.

With `"error"`, the default, a mismatch produces a 400 error, so the dashboard should watch those errors. Retrying the same body won't clear one. With `"drop_block"`, which needs the `thinking-binding-controls-2026-08-01` beta header, the request continues without the affected reasoning. The signal is then in `input_transformations`, so those entries need logging and an alert.

Pick one value for production and monitor its signal. Treat `"drop_block"` as a stopgap, since dropping blocks can raise output tokens.